**One event for the first task and every follow-up**

A developer who has a new session to kick off and a developer whose agent just finished its turn need the same thing: a way to hand over an instruction. In Claude Managed Agents, which is in beta under the header `managed-agents-2026-04-01`, both send a `user.message` event. It doesn't restart a session that paused at its budget, though, because no event does. A follow-up in Python looks like this:

```python
client.beta.sessions.events.send(
    session.id,
    events=[
        {
            "type": "user.message",
            "content": [{"type": "text", "text": "Now add unit tests for that function"}],
        },
    ],
)
```